# Architecture decision record: model instances for a finance education app

**Context.** Our Swift app uses Claude for Foundation Models (beta; iOS 27, macOS 27, visionOS 27 or watchOS 27) to reach Claude through Apple's `LanguageModelSession`. The news screen needs web search and the calculator screen needs code execution.

**Decision 1: two models.** The session type is Apple's, so it has no place for Claude's server tools. They belong to `ClaudeLanguageModel`, and each distinct tool set requires its own instance.

```swift
let relay = URL(string: "https://api.example.com/claude")!

let newsModel = ClaudeLanguageModel(
  name: .sonnet5,
  auth: .apiKey("YOUR_API_KEY"),
  serverTools: [.webSearch(maxUses: 5)]
)
let calculatorModel = ClaudeLanguageModel(
  name: .sonnet5,
  auth: .apiKey("YOUR_API_KEY"),
  serverTools: [.codeExecution]
)
```

Both tools, like the third option `.webFetch`, run on Anthropic's infrastructure in a single round trip with no device-side call. The news model may later gain a `domains` filter, `.allowing([...])` or `.blocking([...])`, which is optional for both web tools, as is `maxUses`.

**Decision 2: the key above is temporary.** `.apiKey` takes a Developer API key scoped to one workspace and is meant for development only. A key inside a shipped app can be pulled out by anyone and used for requests billed to our account. Before release the choice is App Attest or a proxy.

**Decision 3: we ship with a proxy.** Each model will use `auth: .proxied(headers: ["X-App-Token": "..."])` with `relay` as its `baseURL`. The headers travel on every request so that the relay can authorize the caller; `[:]` would send none.

**Consequences.** The relay gets standard Messages API requests, adds a Workload Identity Federation access token or a Developer API key as `Authorization: Bearer <credential>`, and forwards to `https://api.anthropic.com`. Released builds contain no key.